**Hi all! We're opening support to customers in more countries, and our classifier was only ever built for English. If I switch routing to the Claude API, how many models will I be babysitting?**

You won't need a separate model for each language. Claude's multilingual capabilities let it classify support tickets written in various languages without separate models and without extensive translation processes.

Traditional machine learning (ML) approaches typically demand one or the other for every language you support, either a dedicated model or substantial translation work. Avoiding that streamlines support for a global customer base. Keep in mind that language can also be a routing factor in its own right, so consider it alongside intent when you design the system.